**Attaching an abort signal to a request**

Handing an abortable signal to a single Claude API request from the Anthropic TypeScript SDK became possible on 2023-07-13. The client option for this is named `signal`, it is passed as a request option, and version 0.5.5 introduced it. Since 0.5.8, dated 2023-07-22, a streaming request given a signal that is already aborted fails with an error at once.